Claude in Chrome handles the later stage of gift shopping with Claude. After Claude has helped think through ideas that fit each recipient, and perhaps searched notes and messages for hints or used web search to find specific products locally, Claude in Chrome can be used for three tasks: buying the items, booking pickup, and coordinating with other people.